**Settle retention ahead of any code change**

Should a team rewrite its requests for Claude Fable 5.2 first, or look at workspace settings first? For some organizations the settings come first. On the Claude API, Claude Fable 5.2 requests from an organization or workspace lacking 30-day retention fail with a 400 `invalid_request_error`. Turning on 30-day retention for the workspace, or checking eligibility with the Anthropic account team, is the opening move. The organizations concerned are those with a legacy zero data retention (Legacy ZDR) arrangement, under which Claude Opus 5 and Claude Opus 4.8 are available.